A 400 `invalid_request_error` can follow a mixed `tool_use` response in the Claude Messages API, where a server tool waits while your client tools run. The text ``but no `web_search` tool was provided`` means that `tools` stopped defining the waiting tool; other server tools show different names. The text `` `tool_use` ids were found without `tool_result` blocks immediately after `` has two causes: a `tool_result` block is missing, or text or other content precedes the `tool_result` blocks.